Provisioning code that has just made a non-human identity for Claude Platform federation can read the new `svac_...` ID straight from the response. The same object includes `name`, `organization_role`, `created_at` and `type: "service_account"`. In the Python SDK the fields are attributes:

```python
client = anthropic.Anthropic()

service_account = client.organization.service_accounts.create(
    name="inference-worker", organization_role="developer"
)
print(f"id: {service_account.id}")
```

This works because the Admin API's create endpoint for Workload Identity Federation service accounts returns the account it created.